`thinking={"type": "disabled"}` removes thinking from an entire Messages API turn: Claude does not reason at the start or at any later point, and the response consists only of text and tool calls. It works only on models that accept the value, and Claude Haiku 5.5 is one. An effort limit applies to Claude Haiku 5.5 and Claude Opus 5, which take it only at `high` effort or lower. In the Python SDK:

```python
response = client.messages.create(
    model="claude-haiku-5-5",
    max_tokens=1024,
    thinking={"type": "disabled"},
    messages=[{"role": "user", "content": prompt}],
)
```